**Q: A reviewer flagged `autoStop: false` in a teammate's `WorkPoller` setup for Claude Managed Agents. What does the option do, and when is false legitimate?**

`autoStop` (Python: `auto_stop`; Go: `AutoStop`) controls whether the work poller of a self-hosted environment posts a stop signal for each work item after your loop body finishes with it. The default is `true` (Python: `True`).

Turning it off is right in two situations:

1. The loop calls `handleItem()` (Python: `handle_item()`; Go: `HandleItem()`), which posts the stop itself.
2. The loop launches a sandbox for the item and moves on. The worker in that sandbox must then post the stop when the session's work ends.

Check which of those the loop does. The off value is `false` in TypeScript, `False` in Python and `param.NewOpt(false)` in Go. Managed Agents is in beta.